**Giving every run the same working materials**

A climate researcher named Soo-jin has an agent that needs three things each time it starts: her lab's analysis code, an uploaded station dataset and notes kept from earlier work. She has been pasting chunks of all three into the opening message.

The optional `resources` array of a Managed Agents deployment removes that step. In the Claude API's beta `POST /v1/deployments` request, `resources` lists items to mount into the container of each session the deployment creates, up to 500 of them. Every entry has one of three types: `github_repository` for a GitHub repository, `file` for a file uploaded via the Files API, or `memory_store` for a memory store.

```json
"resources": [
  {"type": "github_repository", "url": "https://github.com/example-lab/analysis"},
  {"type": "file", "file_id": "FILE_ID"},
  {"type": "memory_store", "memory_store_id": "memstore_abc123"}
]
```

A private repository also requires an `authorization_token`.